"Who do I ask first?" is the blank line in a runbook that a car rental company's engineer is drafting. The scenario is a linked organization whose security results used to load and now come back as not found, day after day.

For the Security posture endpoint of the Claude Compliance API, the order is fixed. When an organization has returned a 200 before and then returns a 404 on several runs in a row, start internally: find someone with access to the Security posture page and ask whether the page was turned off for that organization. If the answer is no, the next contact is your Anthropic representative. The runbook should raise this once. A lone 404 means only that the organization was not read on that run.